**Q: I remember reading that Claude had 28 security and compliance integrations. That's still the total, right?**

No, 28 was the number at launch. Anthropic introduced 28 integrations between Claude and security and compliance tools on May 21, 2026. An update to that announcement then said that the program had expanded to over 100 security and compliance partner integrations, and it pointed readers to the Help Center for the full list. These integrations run on the Claude Compliance API, the interface that gives enterprise security and compliance teams programmatic access to Claude conversation content and activity events. To check whether a specific provider is included, the Help Center list is the place Anthropic names.